**Q: A tutorial told me to open the Tools tab in the MCP Inspector, but I don't see any tabs at all. Where did they go?**

They show up only after you connect. In version 2 of the MCP Inspector, which you launch from the Python MCP SDK with `mcp dev mcp_server.py`, the Tools, Prompts, and Resources tabs appear once the inspector is connected to your Model Context Protocol server.

Find your server's card and turn on its switch. When the status moves from "Disconnected" to "Connected", the three tabs become available, and you can open Tools to list and test what your server offers. If your tutorial's pictures show another layout, they may be from version 1.